On a 3840x2160 monitor, a weekly newspaper's page-layout agent has to send smaller captures, and its developer wonders what else must be configured so that clicks still hit the real screen.

With Claude's computer use toolset, `computer_toolset_20260801`, and Claude Opus 5.5, two steps in application code are enough, because the toolset takes no display dimensions. Resize each screenshot with a scale factor, keep that factor, and divide returned coordinates by it. Claude answers in the pixel space of the full-display screenshots it received. In this Python sketch, `capture_and_resize` and `perform_click` are the application's own functions:

```python
screen_width, screen_height = 3840, 2160
scale = 0.5
screenshot = capture_and_resize(
    int(screen_width * scale), int(screen_height * scale)
)

def execute_click(x, y):
    perform_click(x / scale, y / scale)
```

Claude sees a 1920x1080 image, so a click it requests at (600, 400) is performed at (1200, 800).